**Hiding profile files from a single srt session on Windows**

Sometimes one sandbox session should see less of the Windows user profile than the standing read grant allows. Anthropic Sandbox Runtime (srt), whose Windows support is alpha, handles this through the session's configuration. Its denies are layered over the grant that otherwise makes listed profile directories readable to sandboxed commands. Masking a file has the same effect on this platform, since a masked file cannot be read on Windows. The entries that do this are `filesystem.denyRead` and `credentials.files`, counting those set to `mode: "mask"`.